Weaker triage calls, and a user who must reason from scratch each time, are the costs that Anthropic's litigation-legal plugin names for running without a captured practice frame. The reason is that matter intakes, chronology builds, brief drafts and status rollups all draw on one file, the practice profile CLAUDE.md. Filling in that frame once, so that everything downstream gets sharper, is the job of the plugin's `cold-start-interview` skill, found in the GitHub repository anthropics/claude-for-legal.